A listener that tracks permission outcomes across a Claude Managed Agents session has three event types to watch. They are `agent.tool_use`, `agent.mcp_tool_use` for tools exposed by connected MCP servers, and `agent.custom_tool_use` for tools handled by your application. The outcome sits in each event's `evaluated_permission` field whether the policy is `always_allow`, `always_ask` or `auto`. The listener has to handle a gap on the third type, since the field is absent from some `agent.custom_tool_use` events.